Four phrases, said explicitly by the user, are the only signals for running the heavier research skill in the Parallel plugin for Claude: 'deep research', 'exhaustive', 'comprehensive report' and 'thorough investigation'. The restriction comes with a cost warning, since the skill takes longer and costs more than `parallel-web-search`. That skill is `parallel-deep-research`.